**My `allowed_hosts` list looks harmless, so why does the Claude Tag API return `credential_host_not_allowed`?**

Check which field the message names, because `allowed_hosts` isn't the only one that can trigger this. The message has this form:

```text
{allowed_hosts or auth.token_endpoint}: includes a host that no credential may reach
```

The Claude Tag API (beta, Claude Enterprise organizations only) returns this code with status `400` when a request to change a Bundle's credentials covers a host that no credential can reach. One of Anthropic's own hosts is an example. The host can be in `allowed_hosts` or in `auth.token_endpoint`. The fix is to drop that host from the request.